**How to ask Claude several questions about one PDF with the Files API (Python)**

These steps use the Anthropic Python SDK and the Files API, which stores files for Claude API requests. The example file is an employee handbook.

**Step 1: Upload the PDF.** Call `client.files.upload()` and pass `file` a tuple of three items: the name, the open file object and the format. The result's `id` attribute holds the file ID.

```python
import anthropic

client = anthropic.Anthropic()

with open("handbook.pdf", "rb") as f:
    uploaded = client.files.upload(
        file=("handbook.pdf", f, "application/pdf"),  # name, file, format
    )

file_id = uploaded.id
print(file_id)  # file_011CNha8iCJcU1wXNR6q4V8w
```

**Step 2: Save the file ID on your server.** Anthropic now stores the handbook, and your app will send this ID in every later request about it.

**Step 3: Reference the file in a document block.** A document block is a content block whose `type` is `"document"`. Inside its `source`, set `type` to `"file"` and `file_id` to the ID from step 1.

**Step 4: Add the question as a text block and send both.** Wrapping the request in a function lets every question reuse the same ID:

```python
def ask(question):
    content = [
        {
            "type": "document",
            "source": {"type": "file", "file_id": file_id},
        },
        {"type": "text", "text": question},
    ]
    return client.messages.create(
        model="claude-opus-5-5",
        max_tokens=4096,
        messages=[{"role": "user", "content": content}],
    )


leave = ask("How many weeks of parental leave do employees get?")
vacation = ask("Can I carry unused vacation days into next year?")
```

The two questions at the end share one upload. Only the text block differs between the two requests, while the document block and its file ID stay the same.